In the Claude marketplace on claude.com, the Verified developer tier marks plugins from developers whose identity has been verified by Anthropic. One plugin with this tier is made by Mnemoverse, which gives hello@mnemoverse.com as its address and describes its product as hosted persistent memory for AI agents. That plugin is named MCP Memory.